**Q: When I ask Claude about my Clarify deals, am I seeing current data? And does connecting it get around the permissions set on that data?**

The Clarify listing in the Claude marketplace addresses both points in one sentence: "Your Clarify data is retrieved in real-time, and permissions are respected." On the first question, the listing's claim is that the CRM data Claude works with is fetched in real time. On the second, it says that permissions hold, so by its account connecting the plugin is not a way around them. The statement is made about a user's Clarify data in general, and the same listing names deals, companies, people and meetings as things users can query.